Claude can create event entries directly in a user's calendar, which makes it possible to turn a travel itinerary into scheduled events with realistic timing. After the itinerary exists, a follow-up prompt handles the conversion, for example: "Add all activities from my itinerary to my Google Calendar with location details and event notes." That wording asks for each entry to carry the place and accompanying notes along with the activity.